**`mock-recordings/` and `.replay/`**

`mock-recordings/` is where `claude plugin eval` (Claude Code v2.1.269 or later) writes agent-mock answers from clean runs, together with an `ADOPT.txt` file. An agent mock is an agent that answers mocked MCP tools. Recordings that have been adopted live in `.replay/<server>/` and are answered without a model call.

```text
evals/results/<timestamp>/mock-recordings/   # written by runs, with ADOPT.txt
evals/mocks/.replay/<server>/                # adopted recordings
```